# How to tag a Claude Code plugin release

`claude plugin tag` is a shell command, run outside a Claude Code session, that marks a plugin release with an annotated git tag. The tag name follows the pattern `<name>--v<version>`, so version 1.0.0 of a plugin called `formatter` becomes `formatter--v1.0.0`.

**1. Point the command at the plugin.** The syntax is `claude plugin tag [path] [options]`. The path is the plugin's directory, and the current directory is used when you omit it. From that directory, the command walks upward looking for a `.claude-plugin/marketplace.json` that lists the plugin. Before it tags, it checks that the version in any such marketplace entry agrees with the version in the plugin's `plugin.json`.

**2. Preview the plan.**

```bash
claude plugin tag plugins/formatter --dry-run
```

No tag is created. The output shows the plugin name, the version and the file that supplied it, the matching marketplace entry if one exists, the tag name, and the `git tag` and `git push` commands that a real run would use.

**3. Choose the annotation.** The tag's message is `<name> <version>` unless you pass `-m` or `--message`. Inside your own message, `%s` stands for the version.

**4. Create and push.**

```bash
claude plugin tag plugins/formatter -m "Release %s" --push
```

The output reads `Created tag formatter--v1.0.0`, followed by `Pushed to origin`. `origin` is the default remote, and `--remote <name>` selects another. Leaving out `--push` creates the tag and prints the push command for you to run. When a push fails, the command exits with an error, but the local tag has still been created.